A university research lab moves to Claude for Teams, and its systems administrator, Ingrid, publishes a central Claude Code policy. One postdoc's workstation shows no sign of it. He installed Claude Code long ago and has never updated it. Another researcher jokes that he could just patch the program himself.

Both cases are real limits of server-managed settings, the configuration that Claude Code clients download from Anthropic's servers. A Claude Code release that is older than the feature neither requests these settings nor applies them, so a workstation running such a release needs a newer version before the policy can reach it.

The joke is accurate too. Server-managed settings are enforced by the client, and anyone able to run an altered Claude Code binary can get past every client-side control, this one included. Ingrid should not count on server-managed settings as a security boundary against such a user.